So that route handlers receive a Zoom access token in `req.zoomToken` even after the stored one has expired, a SaaS app can check expiry in middleware. After loading the user tied to the session, it takes one of two branches: refresh and save when `token_expiry` has passed, or decrypt the stored access token when it has not.

```javascript
if (isTokenExpired(user.token_expiry)) {
  const newTokens = await refreshToken(user.zoom_refresh_token);
  await updateUserTokens(user.id, newTokens);
  req.zoomToken = newTokens.access_token;
} else {
  req.zoomToken = decrypt(user.zoom_access_token);
}
```

"Building a SaaS App with Zoom OAuth Integration", a guide in the partner-built Zoom plugin from Anthropic's knowledge-work-plugins repository, names this middleware `zoomTokenMiddleware`.